**IP allowlist review: three groups to check**

An IP allowlist (beta) blocks requests to covered endpoints from unlisted addresses, so review it against three groups that Claude Managed Agents (beta) setups tend to overlook:

- **Servers that send tool results or approvals.** Without them, sessions waiting on those replies stay paused.
- **Self-hosted sandbox workers and the sandboxes they launch.** Without them, sessions can stay queued or stop making progress.
- **People and scripts that stop an agent.** Without them, nobody at those addresses can interrupt a session, and it keeps running.